**Conversation: planning Claude work at a web agency**

**Priya:** Our client projects use TypeScript, C#, PHP, and Ruby. Does Anthropic's TypeScript SDK tie us to Node.js? One project is on Bun.

**Marcus:** No. It supports Node.js, Deno, Bun, and browsers.

**Priya:** The C# project already codes against `IChatClient`.

**Marcus:** The C# SDK integrates with `IChatClient`, and it supports .NET Standard 2.0+. For the other two, the PHP SDK uses value objects and the builder pattern, and the Ruby SDK gives you Sorbet types and streaming helpers.

**Priya:** Next item. I want to hand Claude our backlog of small refactors. Which of those SDKs do I script that with?

**Marcus:** Look at Claude Code first. It is an agentic coding tool made for delegating coding tasks to Claude. It works at a higher level than a client SDK, since the agent loop, tool execution, and runtime are already provided.

**Priya:** Two clients have also asked for agents of their own. The first has an operations team and wants the agent running on a process they look after.

**Marcus:** That fits the Claude Agent SDK, which is for building agents that run in a process you operate.

**Priya:** The second has nobody to run anything.

**Marcus:** Then Claude Managed Agents is the match, because it runs agents in Anthropic's managed infrastructure. Both products supply the loop, tool execution, and runtime. The question that separates them is whose environment the agent runs in.